**I set my validator to expect our MCP server's URL as the audience of the incoming Claude Managed Agents grant. Is that the right value?**

No. The `aud` claim of a workload authorization grant (the short-lived JWT that Anthropic posts to your token endpoint; beta, available by request) names your authorization server. It is an array whose only item is that server's issuer URL, written exactly as in your metadata:

```json
{
  "aud": ["https://auth.example.com"]
}
```

The MCP server is identified by the request's `resource` parameter, and that value becomes the audience of the access token you issue. For the grant, compare `aud` exactly with your authorization server's issuer.